CA certificate registration is a required step for every MCP tunnel on Claude Platform, where tunnels are in research preview. Anthropic verifies inner TLS to your proxy against the certificate authority (CA) certificates registered on that tunnel. While none of them is active, two things follow: the tunnel cannot accept connections, and it is left out of the agent MCP server picker in the Claude Console. It appears in the picker once a certificate has been registered.